The setup guide for a warehouse inventory service tells Dmitri, a developer on Claude's Pro plan, that any app signing in must first be registered by the customer. The registration form asks where to send users after they log in, and he doesn't know what to type.

This is the case for "Your own OAuth client," an option for custom connectors (links from Claude to remote MCP servers) that use "OAuth" sign-in. It is meant only for servers whose documentation requires a client you register yourself. For that client, Dmitri registers this redirect URL:

```
https://claude.ai/api/mcp/auth_callback
```

In Claude's connector form, he enters the client ID. He also enters the client secret if the server issued one. The steps are the same on Max, and when an organization's connector is added on Team or Enterprise.